A ferry operator's timetable assistant has run untouched for a long while. During a spending review, the developer skips the line that names the Claude model, reasoning that newer models are a quality upgrade for some later quarter and have nothing to do with savings.

That line belongs in the review. Moving a Claude API workload up to the current model in its tier is a cost lever, so a cost profile flags a model that is a generation or two behind. Spend is judged per completed task: even a model with a higher sticker price can be cheaper if it finishes in fewer turns.

Two cautions apply. Model choice is a tradeoff lever, so it comes after the free wins and is validated against an eval. Default effort also differs by model, so an unset `effort` can run a level higher or lower after the move.